A platform engineer at a logistics firm already keeps his agents and deployments in files and manages them with `ant apply`, the Anthropic CLI command for handling resources as code. One piece remains manual: he creates each vault separately, then copies its ID into the deployment's `vault_ids` field, and he has pasted the wrong ID twice.

Two releases of the Anthropic CLI (`ant`) address this. Version 1.34.0, released on 2026-09-18, gave `ant apply` the ability to manage vaults, so they can be handled alongside his other resources. Version 1.41.0, released on 2026-10-14, made `ant apply` resolve file paths in a deployment's `vault_ids`. On 1.41.0 or later he can put a file path in that field instead of a copied ID. Versions 1.34.0 through 1.40.0 manage vaults but predate the path resolution.